CMEK's tool coverage on Claude Platform names eleven features whose data at rest is encrypted with the customer's key. Eight carry no beta label: web search, web fetch, code execution, bash, text editor, structured outputs, computer use, and browser use. Three are in beta: MCP connector, advisor tool, and context management. CMEK means customer-managed encryption keys. Structured outputs come with a caveat, since they're turned off in CMEK organizations for Claude Fable and Claude Mythos models.